**One browser action per turn**

A click, a typed query and an Enter press can share one turn in the Claude API's browser use tool (`browser_toolset_20260801`), or they can be spread over separate turns. The second pattern costs additional round trips, but it is the answer when your executor cannot process more than one call per exchange. To get at most one member call in every turn, include `disable_parallel_tool_use` with the value `true` inside the request's `tool_choice`.